**`max_tokens` or `maxTokens` in PHP?**

*Habit has me typing snake_case for API parameters. How does Anthropic's PHP library spell the token limit, and do I pass everything as one big array?*

The spelling is `maxTokens`, in camelCase. The Anthropic PHP SDK takes the request's fields as PHP named arguments on `$client->messages->create()`, so a basic request to Claude Opus 5.6 looks like this:

```php
$message = $client->messages->create(
    model: 'claude-opus-5-6',
    maxTokens: 16000,
    messages: [
        ['role' => 'user', 'content' => 'What is the capital of France?'],
    ],
);
```

Here `$client` is an `Anthropic\Client`. The three named arguments are `model`, `maxTokens` and `messages`. The array in this request is the value of `messages`: a list of associative arrays, each with a `role` key and a `content` key.